**Q: I built a schedule dashboard as a Claude artifact that reads Google Calendar. If I share it, my teammates will be using my calendar connection, right?**

Normally, no. When a Claude artifact uses connected apps, everyone connects their own apps, and that holds even for a shared or published artifact. A teammate who opens your dashboard would use their own Google Calendar connection rather than yours.

There is one exception: live sharing. With live sharing, the artifact shows results from the connection of the editor who shared it, so if you are that editor, the results come from your connection. Connecting apps to artifacts requires a Pro, Max, Ultra, Team, or Enterprise plan and works on Claude on web and desktop.